Two openings caught Tomás's eye while he was looking for line cook work in a chat with Claude, using the ZipRecruiter plugin. He wants to know what happens next: can he send his applications from the conversation, or will he be sent somewhere else?

It depends on where each job is hosted. To apply through the ZipRecruiter plugin, Tomás signs in to his ZipRecruiter account, or creates one if he has none, and then applies right in the chat. The exception is a job hosted on a company's website. For that kind of job, he finishes applying on the company's site. So if one of his two openings belongs to a restaurant group that hosts the posting on its own website, he completes that application there.